# Code review: relying on a hook's `allow` in the Claude Agent SDK (Python)

**Change under review.** A cleanup agent built with the Python Claude Agent SDK has this deny rule among its options:

```python
disallowed_tools=["Bash(rm *)"]
```

The author proposes keeping the rule and registering a `PreToolUse` hook that returns `allow` for deletions in a build folder, expecting the hook to override the rule.

**Comment 1: the hook's `allow` isn't final.** Hooks are the first step when Claude Code evaluates a tool request. A hook can deny the call outright or pass it on. Returning `allow` doesn't skip the deny-rule and ask-rule steps, which run regardless of the hook result.

**Comment 2: the deny rule wins.** When a rule from `disallowed_tools`, or from a settings file the SDK loads, matches a call, the call is denied and the `canUseTool` approval callback isn't called. Neither a hook's `allow` nor `bypassPermissions` mode changes that result. The proposed deletions match `rm *`, so they stay blocked.

**Comment 3: dropping the rule doesn't give the hook full control.** A `PreToolUse` hook that returns `allow` can't approve an `rm` or `rmdir` command whose target Claude Code recognizes as a critical path, such as `rm -rf ~`.

**Suggestion.** If the goal is to confirm deletions case by case, replace the deny rule with an `ask` rule in settings.json. Claude Code checks ask rules after deny rules and before the permission mode. A call that an ask rule applies to goes to `canUseTool` for confirmation, even in `bypassPermissions` mode. The deny rule must be removed for this to work, because a matching deny rule ends the evaluation first.